**`make reset`**

`make reset` wipes agent state in Anthropic's archived `riv2025-long-horizon-coding-agent-demo` so that work can start fresh. The command does five things:

- It deletes the `agent-runtime` branch, both locally and remotely.
- It closes all open issues with the `agent-building` label.
- It deletes the SSM parameters `/claude-code/current-issue`, `/claude-code/session-id` and `/claude-code/infra/deploy-state`.
- It empties the S3 screenshots and previews buckets.
- It invalidates CloudFront caches.